**Q: I assumed Claude could only read custom fields and visit feeds through the Leadfeeder connector, not change them. Correct?**

No, the connector includes tools that make changes. The Leadfeeder connector for Claude lists `create_custom_field` and `delete_custom_field` for custom fields, and `create_web_visits_custom_feed` and `delete_web_visits_custom_feed` for custom feeds of web visits. Each of these two object types has one tool for creating and one for deleting. Leadfeeder is a service that shows which companies are visiting your website, and its Claude marketplace listing says you sign in with your own Leadfeeder account and stay in control of what the assistant can do.